**The manager who approved our app just left the customer's company. Do they have to link again?**

No. In Linked billing, the Claude API beta feature that lets your app bill its Claude usage to a customer's own Claude organization, the connection belongs to the customer's whole organization. The person who clicked **Link and authorize** needed the Admin or Billing role to approve your app, but the connection isn't tied to that individual. When that person leaves, the connection stays in place, and no one has to repeat the approval because of the departure. Any member who holds the Admin or Billing role can go on managing it from the Linked platforms page in the organization's Claude Console.